**Is it true that Pensive helps instructors spot students who are struggling but never raise a hand?**

Yes, that is one of the benefits claimed for it. Yoonseok Yang, co-founder of Pensive, said the Claude-powered platform "allows instructors to see each group's activity and where they're getting stuck." He added: "This enables targeted intervention exactly where students need assistance." Anthropic's case study on the company says this visibility helps instructors identify struggling students who might otherwise remain silent, and lets them focus their teaching energy where it matters most.